**Giving up a write grant record for a lost volume in srt on Windows**

A write grant that Anthropic Sandbox Runtime (alpha on Windows) kept between sessions cannot be taken off a detached disk, an empty drive, a locked BitLocker volume or an unresponsive share. `srt-win acl forget` still completes and marks it pending. After the volume reappears, cleanup happens at the next session start, `forget` or uninstall, even if the directory was moved on that volume. When the volume is gone for good, a single command drops the record and reports what remains:

```
srt-win acl forget --drop-pending <path>
```